"Use the hello tool to greet tunnel." is the test prompt that closes the MCP tunnels quickstart for Claude Platform (research preview). It is sent in a Claude Console session whose agent has the tunnel configured with subdomain `echo` and path `mcp`. The `hello` tool belongs to the sample MCP server running in Docker Compose. A tool call followed by its result shows that the tunnel works end to end.